**Why an installed plugin can feel generic**

Marisol runs a regional sales team. She added one of Anthropic's ready-made role packages to Claude last week, and the help is sound but reads as if it were meant for any company. She wonders whether she chose badly.

She did not. The README of Anthropic's anthropics/knowledge-work-plugins repository describes its plugins, which are bundles of skills, connectors, slash commands and sub-agents for one job function, as "generic starting points." It says they become much more useful when customized for how a company actually works. Out of the box, the `sales` plugin gives Claude a strong starting point for helping anyone in that role. Making it fit Marisol's team means editing its files to reflect her company's tools, terminology and processes. Those files are markdown and JSON, with no code, infrastructure or build steps.